If the goal is a weekly brief on what changed in some quickly moving technical topic, Claude Managed Agents has a quickstart built for it: an agent that scans software blogs and writes the summary. That quickstart is Field monitor. It can be recognized by one string that acts as its console key and also fills the `template` entry under `metadata` in `agent.md`, namely `field-monitor`.

```yaml
metadata:
  template: field-monitor
```